**Our Entra tenant is in GCC High. What changes for Claude Desktop gateway SSO?**

Two addresses and the sign-in method change, and the same applies to DoD tenants. Register the application at `https://entra.microsoft.us`. Then, everywhere the standard Microsoft Entra ID setup uses `login.microsoftonline.com`, put `login.microsoftonline.us` instead. That covers the Issuer URL in Claude Desktop and the key and issuer settings on your LLM gateway. In LiteLLM, for example:

```yaml
environment_variables:
  JWT_PUBLIC_KEY_URL: https://login.microsoftonline.us/YOUR_TENANT_ID/discovery/v2.0/keys
  JWT_AUDIENCE: YOUR_CLIENT_ID
  JWT_ISSUER: https://login.microsoftonline.us/YOUR_TENANT_ID/v2.0
```

GCC High and DoD tenants also sign in through the system browser. The OS identity broker, which other setups can use in place of the browser, is not the sign-in path for these tenants.